**Design note: how a team shares work with Claude Tag in a channel**

Claude Tag, mentioned as `@Claude`, carries out a task in the thread under the request. It reacts to the message, posts a short note that it has started, and continues without the requester. When the task runs in a channel, anyone there can step in to add context or adjust the plan. All of it stays in the thread, so a teammate can pick up where the requester left off.

New replies from Claude mark the moments that need a person or deliver a result: a question, a problem that Claude cannot solve alone, or the finished work. After asking a question, Claude waits for the answer. A quiet thread usually means that work is under way, since a blocked task usually produces a reply saying so.

Two mechanisms extend beyond a single thread. The first is channel memory. When Claude misses a pattern that the team follows, such as how the team checks work, someone saves the correction with `remember for this channel`. It is stored in the channel's notes and helps everyone in the channel from then on.

The second supports proactive or scheduled work, where Claude should be told what it owns and where a human makes the decision. A north star is one way to do this. A person writes one ambitious, measurable goal, posts it in a channel that Claude reads, and pins it. From there, Claude in that channel can propose work toward the goal on its own.